Corporate legal teams that use a bulk-review tool such as Luminance or Kira need someone to route large clause-extraction jobs to it and check what comes back. Within Anthropic's `claude-for-legal` repository on GitHub, the corporate-legal plugin gives that job to the skill named `ai-tool-handoff`. The skill recognizes that such a tool is in use, passes it the high-volume extraction, and reviews the output at the trust level found in `~/.claude/plugins/config/claude-for-legal/corporate-legal/CLAUDE.md`.